Employee Net Promoter Score, abbreviated eNPS, is one of four ways that Anthropic's human-resources plugin suggests gauging employee engagement. The other three are survey scores and trends, participation rates, and open-ended feedback themes. This list appears under the Engagement heading of the key metrics in people-report, the plugin's HR reporting skill in the knowledge-work-plugins GitHub repository.